**Self-test: four claims about paging through Claude Managed Agents lists**

Decide whether each statement about Claude Managed Agents (beta) is true, then read the answer. A cursor here means the opaque value that a list response returns and that the client passes back in the `page` query parameter.

**1. "A user flips the sort toggle on page three, so I send the current cursor with `order=desc` instead of `order=asc`."**
This fails with a 400. On endpoints that support sorting, the cursor remembers the `order` of the request that produced it. Start over without a cursor when the direction changes.

**2. "I can lower `limit` or change a filter in the middle of a paginated walk."**
True. Unlike `order`, parameters such as filters and `limit` may differ between paginated requests.

**3. "Looping over the result of a list call gives me every item in any Anthropic SDK."**
False. All the SDKs offer an iterator that follows `next_page` automatically, but only Python and TypeScript let you get it by iterating the list result directly. This Python loop reaches every agent:

```python
for agent in client.beta.agents.list():
    print(agent)
```

In the remaining SDKs the plain list result yields a single page, and the iterator sits behind a separate method.

**4. "The SDK iterator can rewind, and any list response tells me how."**
Both halves are wrong. Auto-pagination is forward-only, so going back means reading `prev_page` and passing it as `page` in your own code. That field currently appears only on `GET /v1/sessions`, where it is `null` on the first page. Endpoints without backward pagination omit the field entirely rather than setting it to `null`.